Lucía, a site reliability engineer, has learned to be wary of changing what Claude Code can use mid-incident, because the following reply is often slow. She now avoids `/advisor` for the same reason.

Her caution is right in general and wrong for that command. Claude Code caches by matching the start of each request, the prefix, and tool definitions sit in the system prompt layer at the front. When the set of tool definitions in the request changes between turns, the prompt cache invalidates, since everything after the change is recomputed.

The advisor tool is an exception. Its definition sits after the cache breakpoint, so enabling or disabling `/advisor` leaves the cached prefix intact. Lucía can toggle it during a session without triggering the uncached turn that other changes to the loaded tool definitions cause.